**Which hosts a Claude Tag Google Cloud identity can list**

A host such as `storage.googleapis.com` can be listed on a federated Google Cloud identity in Claude Tag because it is a subdomain of `googleapis.com`. The bare domain `googleapis.com` is valid too, and so is any subdomain of `clients6.google.com`. Those are the only forms permitted, and the field that holds them is **Allowed Google hosts**.